Some work grows over weeks: launch plans change, research builds on what was found earlier, a campaign moves from one stage to the next. Keeping the uploaded documents and the conversation history for such work together in a single workspace is the job of Projects in Claude. The boundary matters when deciding what to put there, because material added to one Project is available only inside it. A procedure that should apply across all chats belongs in a skill, a packaged approach that Claude loads wherever the user is working.